**Cleaning house: I suspect half our Claude API keys are abandoned. Does the Console show which ones still see traffic? Also, unrelated, can I try out tools there without writing code first?**

Open the API keys page in the Developer Console. On December 4, 2024, it gained **Last used at** and **Cost** columns along with sorting by any column, so sorting on **Last used at** brings the stale keys together. The same update added grouping by API key to the Usage and Cost pages, which gives you a per-key breakdown before you remove anything.

On your second question, the Console Workbench added support for tool use on November 20, 2024, two weeks before those key-management changes.